**Why all the double braces? I just want my Claude Managed Agents custom tool to report "All 42 tests passed." from Go.**

The braces come from the shape of `Content`. On `anthropic.BetaManagedAgentsUserCustomToolResultEventParams`, the Go struct for a custom tool's result, `Content` is a slice of union values. The outer brace opens the slice, and the inner one opens a single union element. For plain text you pick the `OfText` variant and give it a pointer to a text block whose `Text` is an ordinary string:

```go
Content: []anthropic.BetaManagedAgentsUserCustomToolResultEventParamsContentUnion{{
    OfText: &anthropic.BetaManagedAgentsTextBlockParam{Text: "All 42 tests passed."},
}},
```

Set it next to `CustomToolUseID`, the ID of the `agent.custom_tool_use` event. Send it only after checking that event's `evaluated_permission`: confirm an `ask` before running the tool, and never answer a `deny`.